# The EnterWorktree tool in Claude Code

A git worktree is an additional checkout of a repository in its own directory. Claude Code's built-in `EnterWorktree` tool moves a session into one, and it has two forms. Called without a `path`, it creates an isolated git worktree and switches into it. Called with a `path`, it creates nothing and switches into a worktree that already exists.

**First entry.** The first time a session enters a worktree, `path` may name a worktree of the current repository. When that repository contains other repositories, the target may also be a worktree of one of the nested repositories. From Claude Code v2.1.352 onward, a self-hosted environment can refuse a nested repository.

**Location and approval.** Entering a worktree relocates both the session's working directory and its write access. For that reason, Claude Code asks for your approval before Claude enters a worktree that lies outside `.claude/worktrees/`.

**Later moves.** The rules narrow once the session is inside a worktree. Only the `path` form remains available, so the tool can't create another worktree from there, and the target has to be under `.claude/worktrees/` of the session's repository. A subagent with a pinned working directory, such as one that uses `isolation: worktree`, is held to the same two limits.

**Availability.** The tool is not always present. After `permissions.blockWritesOutsideWorkingDirectories` is turned on, Claude Code either removes `EnterWorktree` and its counterpart `ExitWorktree` or refuses calls to them.